**From a key ARN to an external key**

A key ARN and a display name are the two values to supply when an AWS KMS key becomes a customer-managed encryption key (CMEK) on Claude Platform. In the Python SDK, the ARN goes in the `kms_arn` field of `provider_config`, next to `"type": "aws"`, and `client.organization.external_keys.create` makes the Admin API call with an `org:admin` access token. Customers on Claude Platform on AWS follow their own setup steps instead.

```python
client = anthropic.Anthropic()

aws_config = {"type": "aws", "kms_arn": "<key-arn>"}
external_key = client.organization.external_keys.create(
    display_name="<friendly-name>", geo="us", provider_config=aws_config
)
print(f"id: {external_key.id}")
```